The beta `inline-tools-2026-09-15` covers defining a tool inside a message on the Claude API, as part of mid-conversation system messages and tool changes. It bears on preserved thinking, where models such as Claude Mythos 5.2 bind each `thinking` block to the tools and messages before it. Without this beta, a same-name tool definition change or a connector that re-lists its tools has no natural append-only form. A rename-and-withdraw workaround exists but is rarely worth it.